**Q: What markup does the algorithmic-art skill use for a single slider? I want to match it when I add my own.**

In the algorithmic-art skill from the anthropics/skills repository, each parameter control is a `<div class="control-group">` with three children. A `<label>` names the parameter. An `<input type="range">` carries `id`, `min`, `max`, `step` and `value` attributes plus an `oninput` handler that calls `updateParam`. A `<span class="value-display">` shows the value. The skill says to add as many control-group divs as there are parameters.

```html
<div class="control-group">
    <label>Parameter Name</label>
    <input type="range" id="param" min="..." max="..." step="..." value="..." oninput="updateParam('param', this.value)">
    <span class="value-display" id="param-value">...</span>
</div>
```